To protect customer data, emails involving sensitive categories such as health information or anything about children are dropped instead of going into an evaluation or training set. For other real cases, the recipient and other personal details are removed by redaction before the case is added. These are the practices of Doppel, the social engineering defense platform, as described in Anthropic's case study of the company.